**Q: Our admin switched on Smart Recording and Meeting Summary for the Zoom account. Does that mean the Claude Zoom plugin's MCP tools no longer need the OAuth scopes?**

No, you need both. The `zoom-mcp` skill in the partner-built Zoom plugin (anthropics/knowledge-work-plugins) calls AI Companion features "feature prerequisites, not scope substitutes."

Semantic meeting search, meeting assets and recording-content retrieval through the Zoom MCP server depend on account features such as Smart Recording and Meeting Summary to return useful results, so enabling them was a needed step. Those settings do not replace the required OAuth scopes, however. For example, `search_meetings` still requires `meeting:read:search`, `get_meeting_assets` requires `meeting:read:assets`, and `get_recording_resource` requires `cloud_recording:read:content`.